**Picking a video resolution in the Zoom Video SDK for Windows**

For HD quality, a Zoom Video SDK for Windows application can request `ZoomVideoSDKResolution_720P`; for a good balance, `ZoomVideoSDKResolution_360P`. Lower settings exist as `ZoomVideoSDKResolution_90P` and `ZoomVideoSDKResolution_180P`, and the highest listed is `ZoomVideoSDKResolution_1080P`. A developer who would rather not pick can hand the choice to the SDK, which is what the Zoom plugin's video-sdk/windows skill recommends. The value for that is `ZoomVideoSDKResolution_Auto`.